**Running Claude Code with a minimal prompt and a small tool set**

A stripped-down Claude Code session has a minimal system prompt and three built-in tools: Bash, file read, and file edit. Any MCP tools loaded with `--mcp-config` remain usable alongside them. If the session uses the Anthropic API, provide credentials either as `ANTHROPIC_API_KEY` in the environment or as an `apiKeyHelper` passed in `--settings`. There are two equivalent ways to start such a session: the `--bare` flag, or the environment variable `CLAUDE_CODE_SIMPLE=1`.